The numbers in the Claude Console look wrong to a freelancer who has just opened an organization for a client's wedding-speech drafting site. They are lower than any of the standard limits published for the Claude API tiers, and she suspects a setup mistake.

The likely explanation is the **Evaluation tier**. New organizations, and organizations with limited usage history, may start there, with limits below the standard tier limits while account history is established. Anthropic uses these starting limits as part of how it prevents fraud and abuse.

The limits increase automatically as the organization builds usage history, so she can keep developing and sizing her traffic to the values that currently apply. Those values, along with the tier name, appear on the Console's Rate limits page at `platform.claude.com/spending/rate-limits`.